Dario supervises support for a software subscription company. His team reports that one customer's live browsing session failed to come back after the customer reloaded the page, although other customers reconnect after a reload. He asks what could differ on that customer's side.

Cookie settings are the thing to check. The zoom-cobrowse-sdk skill, part of the partner-built Zoom plugin in anthropics/knowledge-work-plugins, says third-party cookies must be enabled for refresh reconnection in the Zoom Cobrowse SDK. Refresh reconnection is the recovery of a session after a page refresh, which the skill describes as having a 2-minute window. The skill also warns that a browser's privacy mode may limit certain features.

Dario's staff can ask the customer whether third-party cookies are enabled and whether the browser is in privacy mode, then start the session again with third-party cookies on.